`agent.custom_tool_use` is the event a Claude Managed Agents (beta) agent emits when it calls a custom tool, one that your application runs. In the pattern for keeping secrets on your side, your orchestrator receives an allowed event of this type, makes the authenticated call with the credential it holds, and replies with `user.custom_tool_result`. The reply travels over the same authenticated event stream. No public endpoint is exposed, and the sandbox never sees the secret.